**Our team runs on Claude Platform on AWS. My script for publishing skill updates points at api.anthropic.com. What has to change?**

Change the host and the key, and add a workspace header. On Claude Platform on AWS, Create Skill Version uses a regional host built from `$AWS_REGION`, sends `$ANTHROPIC_AWS_API_KEY` as the bearer token, and passes the workspace ID in `anthropic-workspace-id`:

```bash
curl https://aws-external-anthropic.$AWS_REGION.api.aws/v1/skills/$SKILL_ID/versions \
    -H 'Content-Type: multipart/form-data' \
    -H 'anthropic-version: 2026-10-21' \
    -H "Authorization: Bearer $ANTHROPIC_AWS_API_KEY" \
    -H "anthropic-workspace-id: $ANTHROPIC_AWS_WORKSPACE_ID" \
    -F 'files[]=@/path/to/file'
```

The path `/v1/skills/$SKILL_ID/versions` and the `files[]` form data are unchanged. The files must share one top-level directory with a SKILL.md file at its root.